**My HTTP wrapper throws away response headers. Does that matter for Compliance API retries?**

It does, because two headers drive retry decisions for the Claude Compliance API. On a 429 Too Many Requests, `retry-after` states how many seconds to wait before trying again. The `x-should-retry` header has two jobs: you check it before retrying a 500 Internal Server Error, and a value of `false` rules out retrying a 502, 503, 504 or 529, which otherwise generally get exponential backoff. A wrapper that surfaces only the status and JSON body hides both signals, so change it to pass them through. Keep `request-id` too, since support escalations should include its value.